The token checker in a pet-boarding reservation site builds its list of allowed signature types by copying everything that the login provider advertises. For Claude account login, that yields two entries.

One is enough. The discovery document for signing in with Claude (a beta feature) shows both `ES256` and `RS256` under `id_token_signing_alg_values_supported`, but any given app uses just one of them for its ID tokens, the tokens that identify the person who signed in. An app gets ES256 unless it has been switched to RS256 in the Claude Console. The site should accept only the algorithm that its app is set to, except during a switch. If nobody has changed the setting, the allowed list is `ES256` alone. Refreshes follow the same setting: once a switch takes effect, refreshed ID tokens use the new algorithm, even for earlier sign-ins.